Idle cleanup, the self-hosted Claude Managed Agents feature that deletes `/workspace` files of sessions idle for a set time, must be off for every rollback to an earlier release. The rule covers both rollback methods: redeploying the old release and restoring a database backup. A redeploy is included because it can end in a restore. Make the change in the old release's files and in the new release's files, so cleanup stays off whichever one you start.